A film studio has one crew automating render jobs and another automating trailer uploads, and neither should be able to reach the other's service tokens. An engineer proposes one agent server for both, with a naming rule to tell the secrets apart.

That doesn't separate them. A self-hosted Claude Managed Agents server stores vault credential secrets in your secret manager under a prefix, a name start reserved for it, and it uses one identity that reads the whole prefix.

Give each crew its own deployment. Every deployment needs its own identity and its own prefix or key vault. On AWS Secrets Manager, for example, the prefixes could be `cma-server/render/` and `cma-server/uploads/`, with each identity confined to one. On Azure Key Vault, a role covers a whole key vault and not a prefix, so each deployment gets a key vault of its own.